**Wording a request that a traveler can approve**

An itinerary tool built by Omar's small travel agency runs as an MCP App in Claude. Its button currently sends the text "run opt day 2". Testers see that string waiting for their approval and have no idea what they would be saying yes to.

A message sent with `app.sendMessage` should be written as a request that the user can read and agree to, because Claude acts on it only with the user's agreement. Everything Claude needs should be in the message itself. Omar rewrites the call in his TypeScript view script, where `app` is his connected `App` from `@modelcontextprotocol/ext-apps`:

```ts
const { isError } = await app.sendMessage({
  role: "user",
  content: [
    { type: "text", text: "Suggest a walking order for these Lisbon stops: the castle, the tile museum, and the riverside market." }
  ]
});
```

The new text names the task and lists the stops. It still has to fit within the 8,000 characters that Claude accepts.